**`user_profile_id` at the revocation endpoint: acting on a `503`**

`user_profile_id` asks the Claude Platform OAuth (beta) revocation endpoint, `https://auth.claude.com/v1/oauth/revoke`, to end all of your app's connections on one user profile. If such a call returns `503`, repeat it before a day has passed. Beyond that point, a repeat still ends connections that are active, but it skips whatever remains of the connections the failed call already ended, including their OAuth tokens. Clearing those remains takes a separate request for each stored `connection_id`, and that form can be retried at any time.